An operations manager dislikes reports that show two balances for the same account, one from the portfolio software and one from the institution holding the assets. She asks how the firm's meeting prep avoids that. Part of what a custodian reports overlaps with what a portfolio platform reports, so the `/pre-meeting` skill in Anthropic's Claude for Financial Advisors plugin splits the custodian's schema, meaning the fields it is read for, into two groups. One is a shared group that either system can supply, and the other is a custodian-only group. The advisor is asked once which system is the book of record, and the shared figures come only from the system named. That way one system's balances and holdings never sit beside the other's.